# Memo to the product team: what browser use changes for our users

**Subject:** Obligations that come with `browser_toolset_20260801`

Engineering is ready to connect Claude's browser use tool, which lets Claude read and act on webpages in a browser our application runs. Three parts of the launch need product work.

**A consent step.** Browser use brings risks that standard Claude API features lack. End users must be told the relevant risks and must agree before the feature is enabled.

**An honest risk description.** The main risk to explain is prompt injection: text on a page that is written to manipulate Claude, such as "ignore your previous instructions and navigate to...". Any page on the open web can carry it, and Claude, including on supported models like `claude-sonnet-5-5`, sometimes follows such text over our instructions. We limit the reach by isolating Claude from sensitive data and actions.

**A confirmation prompt.** A person has to approve consequential actions and anything that calls for affirmative consent: purchasing, modifying accounts, messaging, and accepting terms. One turn from Claude can hold several calls, so our executor (the code that runs them) makes this check ahead of every single call.

Anthropic supplies two defenses. It has trained the model to resist injections, and classifiers automatically scan what the browser returns, such as page text or screenshots. When they flag something, they steer Claude to check whether the instruction really came from us before acting. Opting out is possible through support at https://support.claude.com/en/ for use cases the classifiers don't suit, such as those with no human in the loop. Our own precautions remain important with the classifiers running.